# True or false: five claims about async tools clients

Async tools, in the Claude Managed Agents beta (header `managed-agents-2026-04-01`), let a client run a custom tool in the background and message the agent meanwhile. Judge each claim about a Python client, then read the answer.

**1. An existing custom tool must be redefined before it can run this way.**
False. The agent defines the tool as usual. The switch is made at session creation.

**2. If the tool's code raises an exception, the client can log it and send nothing.**
False. The call stays open until it gets a result. The client catches the exception and sends a `user.custom_tool_result` event that has `is_error` set to `True` and text such as `f"Deploy failed: {error}"`.

**3. The agent's words arrive on the session's event stream as `agent.message` events.**
True. Each has a `content` list of blocks, and a client reads the text ones:

```python
if event.type == "agent.message":
    for block in event.content:
        if block.type == "text":
            print(block.text)
```

**4. The first `session.status_idle` event always means that the turn is finished.**
False. When its `stop_reason.type` is `requires_action`, a call still waits on the client, which goes on reading. The reason `end_turn` is what shows a finished turn. A simple client stops at any idle reason other than `requires_action`, and at `session.status_terminated`.

**5. Running every call as soon as `agent.custom_tool_use` arrives is fine for any tool.**
False. A client that skips the check of each call's permission outcome belongs only with tools on `always_allow`. That is the default for custom tools created through the API.